**Q: A vendor emailed us their contract. Walk me through reviewing it with Anthropic's Legal Productivity Plugin. What do I give it, and what comes back?**

Start by running `/review-contract` and uploading the document. Then supply context such as which side you are on, your deadline and your focus areas. The plugin's example wording is: "We are the customer, need to close by end of quarter, focus on data protection and liability".

You receive a clause-by-clause analysis against your configured playbook, with GREEN, YELLOW and RED flags. For the YELLOW and RED items you also get specific redline language, meaning proposed edits. The example workflow ends with sharing the analysis with your deal team. Licensed attorneys should review it before it is relied on, since the plugin does not provide legal advice.